**`updated_at` and versions awaiting a content scan**

`updated_at`, the RFC 3339 timestamp on a `BetaPlugin` object in the Plugins API for Claude Enterprise organizations, normally moves when a new version is added. There is an exception for a version saved in claude.ai that waits for its content scan. For such a version, `updated_at` moves when the version becomes the served version, the one claude.ai serves to members, and not necessarily at the time it is stored.